**Q: My script starts the eval runner in the background and calls the report builder on the next line. The newest variant's score changes each time I rebuild. Why?**

The builder is reading results that are still being written. In a `/claude-api hillclimb` loop (claude-api skill), the runner appends results as cases finish. If you build the report during that window, the row for the current variant is scored on however many cases have landed so far. A later build sees more cases and shows a different number.

Make the build step wait until the round's runner has exited. This applies to both `build-report.mjs` and `build-report-lite.mjs`. A report built mid-run is partial and should not be published.